A workload that federates from Okta to the Claude API through Workload Identity Federation can avoid storing any shared secret. Its public key, in JWK (JSON Web Key) form, is registered with the Okta service app in place of one. The client authentication option that enables this keyless setup is **Public key / Private key**, also known as `private_key_jwt`. Environments with secure storage for secrets may choose a client secret.